To keep sensitive information out of a memory import into Claude, change the wording of the prompt that gets run in the previous AI service so that it leaves those details out. For a personal record of what was exported, ask that service for a Markdown file, which works only if it can generate files. Both options apply to the recommended memory export prompt used in the first step of Claude's import flow.